When a client engagement ends, a design agency's offboarding tool removes the matching Claude project. One removal keeps failing with a message that the project "cannot be deleted as it has chats attached to it", and the developer's retry loop changes nothing.

The Claude Compliance API returns this 409, with type `invalid_request_error`, when `DELETE /v1/compliance/apps/projects/{project_id}` targets a classic project (one where `is_coordinated` is `false`) that still has chats attached. The order of operations is the fix: list the project's chats, delete each one, then retry the project delete.

```http
GET /v1/compliance/apps/chats?user_ids[]={user_id}&project_ids[]={project_id}
DELETE /v1/compliance/apps/chats/{claude_chat_id}
DELETE /v1/compliance/apps/projects/{project_id}
```

The second call runs once per chat. The listing call needs at least one `user_ids[]` value alongside `project_ids[]`, and those user IDs come from List organization users.